"Here's the workspace ID for Claude on our AWS account," a manager wrote to the developer of a gym's workout-plan generator. He added the Bedrock library to the Java project and then could not work out where that ID belonged.

A workspace ID points to Claude Platform on AWS, which has its own dependency in the Anthropic Java SDK, separate from Amazon Bedrock's: `com.anthropic:anthropic-java-aws`. This integration is available in beta. Install it beside `anthropic-java`, using the same version for both:

```kotlin
implementation("com.anthropic:anthropic-java:3.27.0")
implementation("com.anthropic:anthropic-java-aws:3.27.0")
```

`AwsBackend.fromEnv()` reads the ID from the `ANTHROPIC_AWS_WORKSPACE_ID` environment variable and relies on the AWS default region/credential chain for the rest. `AwsBackend.builder()` is the alternative way to create it. Either result is handed to the client builder:

```java
AnthropicClient client = AnthropicOkHttpClient.builder()
    .backend(AwsBackend.fromEnv())
    .build();
```